A consultant named Tomasz is helping three clients let staff sign in with company credentials. One client has a Claude Enterprise plan, one has a Team plan, and one uses only Claude Console. He wants to know who can start today.

The answer depends on the parent organization, the entity that stores single sign-on (SSO) settings for Claude and Console organizations. The Enterprise client already has one, because it is created automatically when the organization is set up. The Team client gets one automatically the first time it starts domain setup, even if it never enables SSO. Both can proceed directly to SSO setup. The Console client has to act first, since a Claude Console organization does not get a parent organization automatically. With no Team or Enterprise plan, it must request one from Anthropic's Sales team.